**Our data export finished, the backup kept running, and the chat window stayed silent about the export. Logs show Claude calling `wait`. Where did its summary go?**

With Claude API async tools, Claude can report on one call and then call `wait` for another. The summary is then text before a tool call, and some models can return such text as a `thinking` block that is empty at their default `thinking.display`.

If your application has to show these reports, give Claude a tool that sends the user a message. Anthropic's model migration guidance includes a sample called `send_to_user`, which isn't specific to one model. The tool makes it more likely that you get the report, but Claude can still write text and then call `wait`.